The sample Claude Code Productivity Report in Anthropic's `claude-code-monitoring-guide` repository covers a single week, headed "June 1, 2025 - June 7, 2025". It opens with an Executive Summary and continues through Usage Metrics, Linear Integration Metrics, Cost Analysis, Actionable Insights, Recommendations and Session Duration Distribution. Charts are written as Mermaid code blocks. This one, with sample figures, appears under Cost Analysis:

```mermaid
pie
    title Token Usage Distribution
    "Input Tokens" : 3245670
    "Output Tokens" : 2156780
```